`POST /v1/vaults/{id}/archive` archives a vault in Claude Managed Agents, where vaults are in beta and require the `managed-agents-2026-04-01` header. A vault groups the credentials registered for one end user, and archiving it cascades to every credential inside. The secrets are purged. The records themselves are retained for auditing.

```
POST /v1/vaults/{id}/archive
```